**Parsing the error text leads nowhere**

Code that branches on the message of a denied federated token exchange has only one value to work with. Claude Platform intentionally keeps the reason out of the response and writes it to the Claude Console's authentication history, which is the place to investigate. In Workload Identity Federation, every assertion denial reaches the caller in the same form: status `401`, error `authentication_error`, and the fixed message `Authentication failed`.